**Onboarding Conversation: What May Change Between Turns?**

*A new engineer and a teammate discuss their Claude API chat app, which runs on Claude Mythos 5.2.*

**New engineer:** I put a turn counter in the system prompt, and you flagged it. Why?

**Teammate:** Claude Mythos 5.2 has preserved thinking. Every `thinking` block is tied to the `system` prompt, tools and messages before it, and the API checks the match on replay. A counter, a date or live state rendered into the system prompt is an accidental break, Tier 1. Drift from converting messages through an SDK or our domain types sits there too. The product needs none of it, so we remove the edit.

**New engineer:** The model does need the current cart contents, though.

**Teammate:** That's tail state. Append it as new turns and leave the earlier versions alone. Re-rendering it each turn is a Tier 2 cause, meaning fixable with the append-only recipe.

**New engineer:** What else is in Tier 2?

**Teammate:** A reminder that we inject for one turn and then strip, a tool set that changes mid-conversation, and a rebuilt description or schema on a tool whose name stays the same.

**New engineer:** Then our "edit last message" button must be trouble.

**Teammate:** It isn't. Editing and resubmitting the latest turn is Tier 0, which needs no fix. Retries, regenerates, rewinds, restored checkpoints and branches are the same, along with `cache_control` markers, a reordered `tools` array, and server-side threshold compaction or context editing. Even a model switch isn't a prefix edit, because the model check is separate.